Which is the better way to hold down token spend on Claude Opus 5: turning thinking off, or reducing effort? Reducing effort is the recommended route. Without thinking, Claude Opus 5 can now and then leak a tool call as text or put internal XML tags into the response that users see. Keeping thinking on is the main defense against both problems. For most tasks at comparable cost, the stronger configuration is thinking enabled with effort set to `low`.